A developer planning to call a Zoom Meeting SDK method from Unreal Engine has two wrapper surfaces to consider, C++ and Blueprint. The method's availability in the C++ wrapper should be confirmed against its availability in the Blueprint wrapper. That advice comes from the Meeting SDK Unreal Guide, which is included in the partner-built Zoom plugin in Anthropic's `knowledge-work-plugins` GitHub repository.